**`timeout_seconds` in a wait call (Claude async tools, Python)**

`timeout_seconds` is an input of Claude's `wait` call that can shorten a hold, the period in which an async tool loop leaves the call unanswered. Anthropic's Python example for the Claude Messages API takes the smaller of any integer `timeout_seconds` and `MAX_WAIT_SECONDS`, the wait tool's `max_wait_seconds` value.

```python
limit = 0
if all(call.name == "wait" for call in calls):
    limit = MAX_WAIT_SECONDS
    for call in calls:
        timeout = call.input.get("timeout_seconds")
        if isinstance(timeout, int):
            limit = min(limit, timeout)
```

Unless every call in the response is `wait`, the limit is 0 and nothing is held.